Adding new teammates, removing departing ones, deciding who belongs to which workspace and auditing API keys can all be automated on Claude Platform rather than clicked through in the Claude Console. The resources involved are members with their roles, invites, workspaces with their members, and API keys, and the interface that manages them programmatically is the Admin API. It serves two organization types, Claude Console and Claude Enterprise. A Claude Enterprise administrator should expect that much of the general Admin API overview describes Claude Console organizations only.